**Q: Our Windows users get "This computer won't start Claude's SSH sign-in helper" in Claude Desktop. Oddly, one colleague with the same lockdown connects fine. What's the fix, and why the difference?**

Windows is blocking a helper program that shows the OpenSSH client's prompts. Allow the helper programs in application control, then have the user try the SSH remote session again.

Your colleague's success may come from a fallback. With Claude Desktop 4.16336.0 or later, and with `sshTransport` (the setting that chooses the SSH client) either unset or set to `auto`, the app's built-in SSH client makes the connection instead if the app itself can't start the helper. Compare the app version and the `sshTransport` value on the two devices, because the fallback depends on both conditions.